**What tools does the Benchling connector expose to Claude, and how many are there?**

There are three. The Benchling connector, which brings the scientific AI of the Benchling R&D platform into Claude, lists these tools on its Claude marketplace page at claude.com/marketplace/plugins/benchling:

- `benchling_agent`
- `benchling_task_status`
- `benchling_agent_edit_entry`

All three names start with the prefix `benchling_`, and two of them, `benchling_agent` and `benchling_agent_edit_entry`, include the word `agent`. The marketplace page gives the tool names without describing each one separately. Using the connector requires that AI Chat be enabled in your Benchling account.